**Two type checks, then an inner list**

Reaching a Skill-generated file in a Claude Messages API response means descending through nested content. With the Python SDK and a current code execution tool version, first keep only blocks typed `bash_code_execution_tool_result`. Next, require that the block's content is typed `bash_code_execution_result`. Finally, step through the outputs listed in `block.content.content`.

```python
for block in response.content:
    if (
        block.type == "bash_code_execution_tool_result"
        and block.content.type == "bash_code_execution_result"
    ):
        for output in block.content.content:
            print(output.file_id)
```

In this loop, `response` comes from a request that used an Agent Skill. The value needed for a Files API download is the attribute `output.file_id`.